A 401 `authentication_error` is what the Claude API returns for requests made with a Developer API key after that key has expired. The expired key can't be turned back on; deleting it is the only action left. Access comes back when you create a new Developer API key in the Claude Console and send requests with that key instead.